A survey builder written in TypeScript annotates its ArkType definitions through `.configure()` so that the form renderer knows the display sequence. The exported JSON is sent to the Claude API as a raw schema and fails on a keyword that the developer never typed into the request:

```json
{ "question": { "type": "string", "x-order": 3 } }
```

Validation libraries are a common origin of such extras: ArkType's `.configure()`, Zod's `.meta()` and Pydantic's `json_schema_extra` can all add keywords that JSON Schema doesn't define. Structured outputs, which fit Claude's JSON to your schema, answer most of these with a 400 error naming the keyword. The Python and TypeScript helpers for JSON outputs relocate them into `description`. Raw schemas and strict tools (`strict: true`) get no such handling, so delete `x-order` before sending on those routes. Claude 5.5 and earlier models differ in some rules and limits.